A pull-request review product has been pasting source files into messages so that the assistant can see the code. In Claude Managed Agents (beta, header `managed-agents-2026-04-01`), the repository can be mounted in the session instead, through an entry in the `resources` array of the CreateSession request body.

```json
"resources": [
  {
    "type": "github_repository",
    "url": "https://github.com/owner/repo",
    "authorization_token": "ghp_...",
    "mount_path": "/workspace/repo",
    "checkout": { "type": "branch", "name": "main" }
  }
]
```

For `"type": "github_repository"`, both `url` and `authorization_token` are required. The `mount_path` field, which sets where the code appears, is optional and defaults to `/workspace/<repo-name>`. The `checkout` field selects what is checked out: a branch as shown, or a commit with `{"type": "commit", "sha": "..."}`. Leaving `checkout` out gives the repository's default branch. A reviewer that must look at one exact commit would use the commit form.